**AWS Marketplace as a channel for Voyage AI models**

AWS Marketplace lists Voyage AI models through MongoDB's seller profile. It is an additional way to get these models, alongside the Atlas Embedding and Reranking API. Instructions appear in the MongoDB documentation under "Deploy Voyage AI models using AWS Marketplace." Voyage AI by MongoDB makes embedding models and rerankers, and it is one provider that Claude Platform developers can consider, given that Anthropic does not offer an embedding model.